**Bare minimum config for an LLM-evaluated hook in Claude Code?**

Two fields are required for a prompt hook. Set `type` to `"prompt"`, and put the text for the LLM in `prompt`:

```json
{
  "type": "prompt",
  "prompt": "Evaluate if Claude should stop: $ARGUMENTS. Check if all tasks are complete."
}
```

`$ARGUMENTS` is a placeholder that stands for the hook input JSON, the data Claude Code passes about the event that fired. Use it to control where that JSON lands in your text. Leaving it out doesn't hide the event data from the model: when `$ARGUMENTS` is not present, Claude Code appends the input JSON to the prompt. Everything else, including `model` and `timeout`, is optional.